**My handler for Claude's bash tool reads `input["command"]` on every call. Is that field always there, or can Claude send something else?**

It can be absent. Claude sets two input fields when calling the Claude API bash tool (`bash_20250124`). The first, `command`, is the bash command to run, and it is required unless `restart` is used. The second, `restart`, is optional and is set to `true` to restart the bash session. A normal call has this input:

```json
{"command": "ls -la *.py"}
```

A restart request looks like this:

```json
{"restart": true}
```

Check for `restart` before reading `command`, so that a restart request doesn't break your handler.